**Briefing: readiness policy for the Zoom Probe SDK**

*Subject.* The Zoom Probe SDK produces a diagnostic stats stream and a final report. An app's interface uses them to make a gating decision with three possible outcomes: allow join, warn, or block. The readiness policy is the set of thresholds behind that decision. The advice below comes from the probe-sdk skill in the Zoom plugin, a partner-built Claude plugin in the anthropics/knowledge-work-plugins GitHub repository.

*Scope and versioning.* The skill advises keeping the policy specific to the product and giving it a version. Its example of a version label is:

```text
policy_version=2026-02
```

*Thresholds.* Each output signal should have explicit thresholds for `allow`, `warn` and `block`. The skill names three kinds of outcome that these thresholds cover: network, audio and video.

*When to revisit.* Two events call for recalibrating the thresholds. One is an upgrade of the Probe SDK. The other is a change to the browser support baseline. The skill's word is "whenever", so the advice applies each time either event occurs.

*What to record.* The policy version should be logged with each final report. The skill gives the reason directly: support can then reproduce decisions. A final report stored with its policy version shows which set of thresholds was in force when the user was allowed in, warned or blocked.